Opening a Claude Managed Agents (beta) session stream with `events.stream(&session.id)` yields only the events that come afterward. For a Rust client that has just reconnected, anything emitted during the gap is missing from the new stream. Those events have to come from the session's event history, which the Rust SDK reads with `list` followed by `auto_pager`.

```rust
let events = client.beta().sessions().events();
let mut stream = events.stream(&session.id).await?; // later events only
let history = events.list(&session.id).auto_pager(); // earlier events
```